**My understanding is that Claude Duet handles bigger jobs too, not just scheduling. Is that right?**

Yes, that's right. Anthropic describes Claude Duet, its proactive agent for work, as able to help across a range of difficulty. At the simple end are administrative tasks such as managing your calendar. The more complex end includes building dashboards, creating financial or sales forecasts, and prototyping web apps. The same agent that proposes a time for a client call can therefore also be handed a sales forecast or a web app prototype. Keep in mind that heavier tasks, like building a financial model, can use more of your plan's limits than a typical conversation does.